# Two agents, one question: does it need `send_to_user`?

Consider two long-running, asynchronous agents built on Claude Fable 5. A `send_to_user` tool is a client-side tool whose input is a message for the user: the application renders that input directly in its UI and returns a simple acknowledgement as the tool result, and the agent's turn continues.

**Agent A renames files across a large repository.** Its user only wants a rough sense of how things are going. For routine progress narration of this kind, Claude Fable 5's own summaries are typically adequate, so Agent A usually does without the tool.

**Agent B prepares a product launch.** Partway through, it drafts an announcement that the user will paste elsewhere, reports that 42 of 60 pages are updated, and answers a question the user typed while the loop was running. A deliverable, a progress update with specific numbers and a direct mid-loop reply all have to be seen exactly as written before the task finishes. Agent B gets the tool, and because tool inputs are never summarized, each message arrives intact.

Agent B's system prompt also needs language telling Claude Fable 5 to call the tool between tool calls, and only for user-facing content. Narration and internal reasoning stay out of it, since over-calling the tool for such text defeats its purpose.

**What both agents can use.** In extended or agentic conversations, Claude Fable 5 can write text that is hard to follow: dense arrow-chain shorthand, deep implementation detail, references to thinking the user never saw, or overly technical phrasing. A communication-style addendum in the prompt mitigates this by distinguishing two audiences. Terse shorthand is acceptable between tool calls, whereas the final summary is written for someone who saw none of that work.